**Counterpoint: "The SDK thread helper replays for us, so 404s are solved"**

The claim has a basis. On message threads (Claude Messages API, beta header `message-threads-2026-08-12`), the SDK thread helper answers `thread_not_found` by sending one replay itself: a create request holding the full conversation, with earlier turns' `cache_control` breakpoints left out. Four gaps remain.

*The replay may carry a bad response.* It can include one that stopped with `schema_enforcement_failed`, which should be left out.

*A replay can be the wrong fix.* A `passthrough` user profile ID must be the same on every request of a thread or absent from all. Adding, changing or dropping it returns `thread_not_found`. If the mismatch was accidental, correct the ID and retry, because a replay can lose earlier thinking blocks.

*The error can return.* New messages can cause it: a first image in an image-free conversation, a `compaction` block with a summary, or, with async tools, a `tool_result` with `status: "running"` or a later result for that call. Async results go into the replay, since a create request accepts every result that an unthreaded request accepts. Another such block later can raise the error again, which doesn't always mean storage failed.

*Some conversations may not be storable.* A 404 right after a replay can mean the API can't store the conversation, a very large one for instance, so send it without `thread`. The helper replays every turn unless created with `unsupported_request_behavior` set to `continue_unthreaded`. Ruby writes the value `:continue_unthreaded`. TypeScript and PHP name the option `unsupportedRequestBehavior`, as does Java with `CONTINUE_UNTHREADED`. `UnsupportedRequestBehavior` takes `ContinueUnthreaded` in C# and `BetaMessageThreadUnsupportedRequestBehaviorContinueUnthreaded` in Go.